Renzo, a copywriter who likes to know how his tools work, is about to click **Allow** on QuickDesign's consent screen in claude.ai. He asks where the resulting credential will be kept once the popup closes.

The credential is an OAuth token, which claude.ai obtains in the background so that chats can call the `quickdesign_*` tools on QuickDesign's remote MCP server. QuickDesign's skill documentation describes two storage locations. On the server side, it says, tokens are stored hashed-at-rest, which means QuickDesign keeps a hash in place of the readable token. The plaintext token, according to the same documentation, lives only in claude.ai's secure storage.

The documentation also tells Renzo that these tokens are scoped to `aud: 'mcp'` and that he can revoke them anytime from QuickDesign account settings or by removing the connector in claude.ai.